Sign in, check credit, create, copy: that sequence produces the secret key needed for requests to the Anthropic API. All of it happens in the Claude Console, where new users start by creating an account. The credit check is done on the Billing page, and the key itself is made on the API keys page. Copying comes last and cannot be postponed, because the full key is shown a single time.